Claude Models on Google Cloud comes in two offerings, and they list thinking differently. Thinking is the feature that lets Claude work through a problem before answering. The Anthropic managed offering provides it through both the Messages API and Managed Agents. The Google managed offering lists it through the Messages API alone. In each listed case, all Claude models are covered.